"Putting it all together and next steps" is the final section of "AI Capabilities and Limitations", a 13-lesson course on Claude Academy. It includes two lessons, "When Properties Collide" and "Next Steps", listed in that order. The section follows Steerability, which is the last of the course's four core topic sections.